`httpx2`, the maintained fork of `httpx` that serves as the HTTP layer of the `anthropic` Python SDK 1.x, supplies the transport and proxy types that the SDK used to name itself. Imports and references to the four removed names must be updated.

| Removed | Use on 1.x |
|---|---|
| `anthropic.Transport` | `httpx2.BaseTransport` |
| `anthropic._types.AsyncTransport` | `httpx2.AsyncBaseTransport` |
| `anthropic.ProxiesTypes` | `httpx2.Proxy` |
| `anthropic._types.ProxiesDict` | `httpx2.Proxy` |